An engineering manager is asked to assign three developers to an internal reporting tool, which would pull them away from the core product. She looks for evidence that the requesting team could build it themselves. Anthropic's customer story about Spring.new contains a direct comparison. Organizations using the platform report time savings on internal tool development: projects that previously required three-person teams working two months are now completed by business users in 1-2 hours. Spring.new makes this possible by letting business teams build custom applications through natural language prompts, using Claude on Google Cloud's Vertex AI. The comparison comes from what those organizations report, and it concerns internal tools, the same kind of project on the manager's desk.